**Getting Claude to control your screen from the desktop app**

Letting Claude operate apps on a Mac (macOS 14 or later) or a Windows PC starts with a current Claude Desktop build: install or update it from claude.com/download, then restart it. Next, open **Settings > Capabilities**, find **Computer use**, and turn on **Enable computer use** if it is off. A Windows user is finished at that point. A Mac user has one more step, granting the Accessibility and Screen Recording system permissions. Pro, Max, and Ultra plans include computer use in the Code tab. Team and Enterprise have it in public beta, after an Owner enables it for the organization.